**Giving a whole agency or one organization the same skills**

An agency that has moved from Claude for Government Web may want all of its users, or only the members of a single organization, to have an identical set of skills in Claude Desktop. Shared projects aren't available for this, since projects stay on each user's device. Administrators get the result in the Claude for Government admin portal instead, where they add the skills as a plugin for the tenant or for one organization.